Cached tokens and standing instructions bring a conversation closer to being summarized just as new messages do. Three additional Claude Haiku 5.5 sessions, which Anthropic set up with a 50,000-token trigger and a system prompt of 22,000 tokens, demonstrated this for the system prompt. The feature behind the behavior is compaction at a token threshold on the Messages API: it sizes the entire prompt against the trigger, with the system prompt, cache reads and cache writes all part of the total.